**Our company already runs an identity provider for its services. Can those services use it to authenticate to the Claude API?**

Yes. The feature is Workload Identity Federation (WIF). With WIF, a workload authenticates to the Claude API using a short-lived identity token that your own identity provider issues. The setup involves three concepts: federation issuers, federation rules and service accounts.

SPIFFE, the CNCF standard for workload identity, shows the flow. You register the OIDC discovery URL of your SPIRE trust domain as a federation issuer and write a federation rule matching the workload's SPIFFE ID. The workload then presents its JWT-SVID, a signed JSON Web Token, to Anthropic's token-exchange endpoint. A successful exchange returns an `access_token` that begins with `sk-ant-oat01-`.